A training budget request lands on the desk of an engineering manager at a car-wash franchise. The team behind the customer-review responder asks for two days to study the new major release of their Python client for Claude, expecting a redesigned way of making calls.

There is no new design to study. Version 1.x of the `anthropic` Python SDK is deliberately a small step from the last 0.x release: no method was restructured, and no new pattern is required. What changed is that long-deprecated surface was removed, `httpx2` replaced `httpx` underneath, and Python 3.10 became the minimum.

Almost every required edit is mechanical. The time is better spent listing affected call sites, installing 1.x, and comparing that list with `pyright` or `mypy` output, which flags nearly all of the edits.